Before a team demo, a data scientist named Amara scrolls through raw message objects, trying to work out where her agent handed work to a specialist and what it asked for. The Claude Cookbook's chief of staff notebook, built on the Python Claude Agent SDK, has a helper for this. `visualize_conversation(messages)` displays the conversation timeline as HTML after a run.

```python
from utils.agent_visualizer import reset_activity_context, visualize_conversation
from chief_of_staff_agent.agent import send_query

reset_activity_context()
result, messages = await send_query(
    "/budget-impact hiring 3 senior engineers.",
    output_style="executive",
)
visualize_conversation(messages)
```

The input is the second value that `send_query()` returns. The timeline shows task descriptions and prompts, and visual separators mark where delegation to a subagent begins and ends. The function is imported from the notebook's own `utils.agent_visualizer` module rather than from `claude_agent_sdk`, so Amara needs that module alongside her code.